**I'm well into the reading plan Claude made for my literature review, and I've realized one patient population is barely covered. Do I have to start over?**

You can extend the plan you have. With PubMed connected, tell Claude what is missing, whether a mechanism, a population or an intervention. Ask it to search for papers on that gap, evaluate them, add the best ones to your roadmap (the reading guide it created), and show where they belong in the order. For example:

"I'm seeing a gap in my coverage of [specific mechanism/population/intervention]. Search PubMed for papers specifically addressing this, evaluate them, and add the most relevant ones to my roadmap. Where do they fit in my reading sequence?"